A lab manager at a university tags the group's Slack bot and gets a useful summary of an equipment question. He tags it again with "now make that shorter," and the bot has no idea what "that" refers to. He asks the graduate student who set it up whether something is broken.

Nothing is broken. The bot runs on the Slack × Claude Managed Agents quickstart bridge from `anthropics/claude-quickstarts`, where each @mention starts a fresh Managed Agents session through `sessions.create`. The agent therefore has no memory across turns. The bridge is stateless: session `metadata` such as `slack_channel` and `slack_thread_ts` tells it where to post the reply, and there is no database or mapping table.

For threaded conversations, the bridge's `skill.md` says to cache `thread_ts → session_id` and send follow-ups via `sessions.events.send` instead of `sessions.create`.